"Which of my conversations dealt with the CSV export bug?" Ben, who maintains an analytics tool, asks Claude this and gets no match. He knows that the work happened, and he remembers archiving it after the fix shipped.

The default scope of Claude's view across sessions in the Code tab of Claude Desktop explains the gap. When Claude lists Ben's other sessions, by default it sees the 20 most recently active ones, and it skips archived sessions unless he asks for them. It also never lists the session that he is asking from, so the current conversation won't appear in any result.

Ben rephrases his request to name what he needs: "Include archived sessions. Which one fixed the CSV export bug?" An older session that was never archived can also fall outside the default 20.